# Questions and Answers: Consent and Privacy with HealthEx in Claude

The HealthEx connector lets Claude Pro, Max, and Ultra users in the United States bring their health records into Claude.

**How long does my consent last?**
Setup asks for two authorizations, each good for up to 1 year. One permits HealthEx to access records on your behalf. The other permits Claude to connect to your data in conversations that access the HealthEx MCP server.

**Can I back out early?**
Yes. You may withdraw consent, disconnect the HealthEx connector, or do both at any time. You can also view your permissions or limit them without revoking them entirely.

**When does HealthEx retrieve data?**
Retrieval happens only on request. HealthEx follows a privacy-first, minimum-necessary model, with explicit, task-scoped consent governing all access.

**Could Claude connect without my knowing?**
No. The connection exists only if you explicitly turn the integration on.

**What about my other connectors?**
In a conversation where HealthEx data is being discussed, you must consent to each integration. This requirement protects sensitive health data from being shared inadvertently with other connectors.

**Are these chats used for model training?**
Chats that use the HealthEx integration are never used to train Anthropic's models.

**Will Claude carry my health details into later chats?**
The memory feature is designed so that Claude does not use sensitive health data in future conversations. Your areas of concern are still kept in mind.

**Where are the full terms?**
Anthropic's Consumer Health Data Privacy Policy describes how your information is collected, used, and protected.